A special education co-teacher sits in front of an empty prompt box. He needs a leveled text for next week's lesson and is unsure which details to include.

The "Differentiated materials challenge", an exercise in Claude Academy's "AI Fluency for K-12 Educators" course, lists what a Description prompt should name. Description is the course's term for communicating a vision so the model can act on it. For instructional material, the prompt names four things:

- the standard or learning target the material supports
- the range of learners in the room
- at least one specific accommodation need
- what students will do with the material

His prompt could state that the target is identifying a main idea, that readers range from below grade level to above it, that some need vocabulary defined in context, and that students will annotate the text in pairs.